Kwame has inherited a colleague's admin duties at a nonprofit, and nobody wrote down how a particular add-on was set up for installation. He knows the add-on's ID and wants a Go snippet that shows what is currently configured before he touches anything.

For that, the Anthropic Go SDK (anthropic-sdk-go) offers the beta method `client.Beta.Organization.Plugins.InstallationSettings.List`, which lists the installation settings of one organization plugin. It calls GET /v1/organizations/plugins/{plugin_id}/installation_settings.

```go
// params is an anthropic.BetaOrganizationPluginInstallationSettingListParams
page, err := client.Beta.Organization.Plugins.InstallationSettings.List(ctx, pluginID, params)
```

The call returns `*pagination.PageCursor[anthropic.BetaPluginInstallationSetting]`, a page of setting objects. Its string argument is the plugin ID, which Kwame already has. The two sibling methods, `Update` and `Remove`, work differently: they take a target, the final path segment that identifies one setting, in that position.